The `user` role on a message does not mean that a person wrote it. With async tools on the Claude Messages API, an application answers a slow call with `status: "running"`, and if Claude then ends its turn, the application delivers the late results in a new `user` message. That message must not be counted as the user's approval of a risky call. Claude's response to it can call tools or end the turn again, so a risky call in that response has not been approved by the delivery.